**`claude plugin validate` advice and settings-file warnings**

`claude plugin validate` gained a piece of advice in Claude Code 2.1.295 (October 8, 2026): when a plugin's README has no install line, the command prints the line to paste. This advice never changes the exit code, even with `--strict`. In the same release, `claude plugin install`, `enable`, `disable` and `marketplace add` started to warn when the settings file they write to does not load.